A finance manager is preparing a one-slide case for adding an AI teammate to the company's Slack, and the board wants numbers from real companies.

"The Claude Tag guide for startups", which Anthropic published on November 13, 2026, lists headline results from the startups it interviewed. Claude Tag is used by adding @Claude to a Slack channel. The reported figures were:

- 21 minutes from Slack mention to open PR (pull request)
- 134 pull requests merged from Slack threads
- 5 minutes for the daily end-of-shift update, down from 1 hour
- under 1 hour from client ask to no-code solution
- 2 days from Slack question to production
- recurring reporting prep cut from days to hours

The guide presents these as examples of how the needle moved for the startups it spoke with, so the manager should label them as those companies' results.